**Q: Postiz only handles the text-heavy networks like X and LinkedIn, right? We mostly publish on TikTok and Instagram.**

No, its reach is wider than that. Postiz, the social media automation plugin for Claude Code made by Nevo David, supports 28+ platforms in total. X and LinkedIn are among them, but so are TikTok and Instagram, along with Reddit, YouTube and Facebook. Those seven are the platforms named in the plugin's claude.com marketplace listing, which adds "and more" to cover the rest. Both of the networks you rely on are therefore named explicitly, and the listing even gives "Upload this image and create a post with it on Instagram" as a sample prompt.